**I just saw a Design plugin in Claude Cowork. Is that only for checking design systems?**

No, it covers much more of a designer's job. The Design plugin for Claude Cowork is meant to accelerate design workflows from exploration through to pixel-perfect specs. Its scope includes critique, design system management, UX writing, accessibility audits, research synthesis and dev handoff. Design system management is one item on that list, served by the `/design-system` command, and UX writing is served by `/ux-copy`. If an admin manages plugins for your organization, the Design plugin may not be available to you yet.